# Runbook: a whole project team leaves your Claude Enterprise organization

Use this runbook when several people leave a Claude Enterprise (claude.ai) organization together and at least one of them created Admin API keys.

**1. End each person's access.** Begin by signing the person out of the identity provider. Next, sign them out of Claude (the Admin API sign-out endpoint is in beta). Finish by removing them or, if the organization requires single sign-on, disabling their identity provider account. Do not rely on disabling alone, because sessions that are already open might survive it. Under SCIM-managed membership, API removal returns 400.

**2. Replace their Admin API keys.** Step 1 does not touch keys. They belong to the organization, and those created in claude.ai never expire, so each remains active with its original scopes after its creator is removed, deprovisioned, or downgraded. Anyone with a copy of the secret can still use it. Create new keys, switch the integrations over, and only then delete the old ones, either at https://admin.claude.com/api-keys or in the **Keys** section of https://claude.ai/admin-settings/api-access (**API** under **Organization settings**).

**3. Audit the groups.** List the groups and note the `id`, `name`, and `role_ids` of each. For every group that carries sensitive roles, read all pages of its members and check the emails against the identity provider's roster:

```text
GET /v1/organizations/rbac_groups/{rbac_group_id}/members
```

**4. Remove anyone who no longer belongs in a group.** With a key that has `write:rbac_groups`, send:

```text
DELETE /v1/organizations/rbac_groups/{rbac_group_id}/members/{user_id}
```

Groups of type `scim` are the exception. Their membership is edited in the identity provider, so pass those names to whoever administers it.